**`session.error` and the retry that follows an MCP auth failure**

`session.error` is the event that a Claude Managed Agents session emits when a vault credential turns out to be invalid for a declared MCP (Model Context Protocol) server. The event describes the auth failure. Session creation itself still succeeds in this case. The platform retries authentication at the next transition from `session.status_idle` to `session.status_running`.